**Do I really have to run separate reports for humans, bots, and keys, then merge them to compare call volume?**

One report does it. The beta Usage and Cost Analytics API has an `actor` dimension, meaning the identity a request is attributed to, which covers users, service accounts, and API keys together. Group by it and order by request count with the Anthropic Python SDK:

```python
import anthropic

client = anthropic.Anthropic()

rows = client.beta.organization.analytics.usage.list(
    starting_at="2026-08-01T00:00:00Z",
    ending_at="2026-09-01T00:00:00Z",
    group_by=["actor"],
    order_by="requests",
    limit=25,
)

for row in rows:
    print(f"{row.group.actor}: {row.usage.requests}")
```

The busiest actors print first. The SDK fetches further pages as you iterate, so `limit=25` is just the page size; stop the loop yourself if you want only the top 25.